`console.url` is the address where people open the console on a self-hosted Claude Managed Agents server. Its environment variable is `CMA_CONSOLE__URL`, and it has no default. Risk detection email alerts link to this address. If it isn't set, the alerts carry no link.

```yaml
console:
  url: https://cma.example.com
```